A materiality threshold of typically 3-5% of a key benchmark is one yardstick for scoping accounts under SOX 404: a balance above it points to a significant account. Two other factors sit beside it. An account with a high volume of transactions carries more risk of error, and an account may rest on significant estimates or judgment. These three make up the quantitative factors in the `audit-support` skill from Anthropic's finance plugin, which notes that auditors ultimately assess materiality.